Tired of container commands failing, Marcus, a backend engineer, is about to let everything Docker-related bypass Claude Code's Bash sandbox with one sweeping entry. He reasons that the Docker program itself is trustworthy.

The risk lies in what the program is told to run. Commands matched by `sandbox.excludedCommands` run with no sandbox limits. Claude can first edit a script or a Docker Compose file and then execute it unsandboxed through the excluded command. Because excluded commands go through permission rules and the permission mode, that run may not even prompt Marcus.

For that reason, every pattern should be as narrow as the program allows. Marcus only needs Compose, so in `~/.claude/settings.json` he excludes that subcommand alone:

```json
{
  "sandbox": {
    "excludedCommands": ["docker compose *"]
  }
}
```

Even this narrow entry still lets an edited Compose file run outside the sandbox.